Marisol runs a landscaping company and spent a call last month describing the weekly numbers she wants. This week she types "send me the usual report" and worries she'll have to explain everything again.

The report-pack skill in Anthropic's Small Business plugin (in the anthropics/knowledge-work-plugins repository) is written to prevent that. It tells Claude to check for a saved report definition first, on every run, and never to re-interview the owner about a pack that is already saved. A saved definition is the stored spec that the `report-builder` skill produces when a pack is first built. If Marisol's pack exists there, it reruns without questions. Only a brand-new pack gets a confirmation step, and it gets exactly one. The skill's reasoning is that re-asking someone to describe a report they defined last month is the fastest way to make the command feel broken.